`data` and `next_page` are the two top-level fields in a response from List Memory Versions, the beta Amazon Bedrock endpoint that lists the history of a Claude Managed Agents memory store. `data` is an array of the memory versions on the current page, with the newest first. `next_page` is an opaque cursor that starts with `page_`, and it is `null` once no more results remain. A client sends that cursor back in the `page` query parameter to fetch the following page.

```http
GET /anthropic/v1/memory_stores/{memory_store_id}/memory_versions?page={next_page}
```